**Which clients read a customer's token from a file**

Three clients can load a Linked billing customer's access token from disk: the Claude Agent SDK, Claude Code, and the Anthropic SDK. The token sits in a credentials file that belongs to a configuration profile, an arrangement suited to an agent's sandbox under the Claude Platform OAuth Beta Service. The client needs two pieces of information to find the file, and each has its own environment variable. The path of the configuration directory goes in `ANTHROPIC_CONFIG_DIR`, while the profile's name, for example `customer`, goes in `ANTHROPIC_PROFILE`.